**Q: My understanding is that the Investment Banking plugin's teaser skill checks anonymity as its own step, after drafting and before producing files. Is that right?**

Yes. The teaser skill, part of the Investment Banking plugin in Anthropic's anthropics/financial-services repository, lays out a four-step workflow for drafting an anonymous one-page teaser for a company sale. Step 1 gathers inputs about the company and the intended buyers. Step 2 builds the teaser structure, the one-page layout itself. Step 3 is the anonymization check, which makes sure the page doesn't inadvertently identify the company. Step 4 produces the output. The anonymization check therefore sits between structuring the teaser and generating the final documents.